**Q: What do I get back from `code-explorer`?**

The `code-explorer` agent in Anthropic's Feature Development Plugin traces how existing features execute, and its output has five parts. It reports entry points with file:line references, meaning a file path plus a line number in the style of `src/auth/AuthService.ts:45`. It also gives a step-by-step execution flow, the key components with their responsibilities, and architecture insights. The last part is a list of essential files to read. During Phase 2 of the `/feature-dev` workflow, Claude reads all the files that the explorer agents identify and then presents a summary of the findings.